Whether Claude Haiku 4.5 disappeared from a person's model selector on October 29, 2026 depended on the plan. Free, Pro, and Max users lost it in chat, Claude Cowork, and Claude Design, and Claude Haiku 5.5 replaced it for them. The plans that saw no change and still have Haiku 4.5 are Team and Enterprise.